An async tool call, which the application first answers with `status: "running"` and completes later, is not timed by the Claude Messages API. The API measures no timeout for the running call. It also keeps no connection open during a wait, the period in which the application leaves Claude's `wait` call unanswered. The conversation continues only when the application sends its next request with the result.